**Q: So our users do stick around, but only because I'm emailing them constantly, handing out perks and following up one by one. I'm exhausted. Does that tell me anything?**

It matches what the effort test in Anthropic's "The Founder's Playbook: Building an AI-Native Startup" describes as the period before product-market fit. At that point, retention requires constant intervention: frequent outreach, incentives, personal follow-up and heroic founder energy spent keeping users engaged. After product-market fit, the product starts doing that work on its own. The guide says that when things begin pulling instead of pushing, the shift in effort is one of the clearest signals that something real has changed.